Suppose a user of a chat app asks Claude, "What open pull requests are there across all my repositories?" An answer depends on tools that can reach GitHub's API. The developer could write those tools, or could have their server act as a Model Context Protocol (MCP) client and connect to a server where such tools already exist as schema-and-function pairs that call GitHub. The second route uses a GitHub MCP Server.